**Three credentials side by side: grant, client assertion, access token**

When a self-hosted Claude Managed Agents deployment needs to reach an MCP server, up to three credentials are in play. The workload authorization grant is the signed JWT that the deployment presents to an OAuth authorization server. The client assertion appears only when that server requires a registered client. The access token is what the server issues in return.

| | Grant | Client assertion | Access token |
|---|---|---|---|
| Goes to | Authorization server | Authorization server | MCP server |
| Audience | `aud` holds the authorization server's issuer URL | `aud` is that same issuer URL | One that only the MCP server in `resource` accepts |
| Lifetime | `exp` must not have passed | `exp` is 150 seconds after `iat` | Short-lived |
| Reuse | `jti` must be new | Each `jti` is accepted once | Bearer token, issued with no refresh token |

The grant carries a distinguishing header: `typ` must be `oauth-wag+jwt`, a value that follows the Workload Authorization Grant draft specification. Its signature has to be `RS256`, `ES256`, `ES384`, or `ES512`, verified under the key set that the server trusts for the grant's `iss`.

The client assertion relies on the same key set, because the client is registered with `private_key_jwt` under it. Two further limits apply to that registration. The client ID must differ from the deployment's issuer URL, and the client may use the JWT bearer grant type and no other.

For both the grant and the assertion, a self-signed version must fail on its signature.